**Questions and answers: identity events in Claude Enterprise audit logs**

*Can the log show which method someone used to sign in?*
Yes. Single sign-on (SSO) logins appear as `user_signed_in_sso` with the relevant `domain` in the event info. Google and Apple logins appear as `user_signed_in_google` and `user_signed_in_apple`, each with the `email_address` used. Signing out is `user_signed_out`.

*Are name changes tracked?*
`user_name_changed` records both `old_name` and `new_name`.

*Do unsuccessful magic links leave a trace?*
Both `user_requested_magic_link` and `user_attempted_magic_link_verification` include `is_successful` next to `email_address`, so success and failure can be told apart at either stage.

*What is logged for phone codes?*
Sending one produces `user_sent_phone_code`, and verifying with it produces `user_verified_phone_code`. Each lists the `phone_number` and a `channel` of SMS or Call.

*Which event shows a change in SSO enforcement?*
Look for `org_sso_toggled` and read `sso_enforced`. The beginning of an SSO setup is `org_sso_add_initiated`. Individual connections are covered by `org_sso_connection_activated`, `org_sso_connection_deactivated` and `org_sso_connection_deleted`, whose entity type is `sso_connection`. Toggling JIT is logged as `org_jit_toggled`.

*Does a Microsoft identity ever appear?*
It does, in hashed form, when a sensitivity label is added to the organization's blocked labels. `org_sensitivity_label_blocked` holds `signer_oid_hash` for the Microsoft account that signed in and `role_template_id` for its Microsoft Entra role, plus `entra_tenant_id` and `label_id`. Its counterpart, `org_sensitivity_label_unblocked`, holds just `entra_tenant_id` and `label_id`, and covers removal from the blocked labels, including when the tenant was disconnected. Both events have a date added of 2026-11-23.